When a caller already knows which files it wants metadata for, the Claude API's beta Files API can look up as many as 100 distinct file IDs in one list request, with the cap applied after de-duplication. Such a request is never paginated: everything arrives on one page with a null `next_page` cursor, and the `page` and `limit` parameters cannot accompany it. The filter that does this on `GET /v1/files` (List Files) is the `ids[]` query parameter.